Risk detection emails in self-hosted Claude Managed Agents, sent when email is set up, have two triggers. One is a daily check, the scheduled review of agent sessions, that finds new **High risk** sessions. The other is risk detection pausing an agent. A **Medium risk** session gets a flag but no email. Sessions that an administrator dismissed, which removes their flag, are left out of email as well.